The post-parity burndown prompt in Anthropic's Claude Code Migration Kit tells Claude how to respond when the `BUG(port)`, `TODO(port)` and `PERF(port)` markers left by a port show a recurring pattern. Its wording is: "A recurring marker pattern is a rulebook indictment, same as ever: queue the amendment for me." The pattern is held against the migration rulebook, and Claude queues an amendment to that rulebook for the user.